**Q: Besides synthesizing information, does T. Rowe Price give Claude Cowork any work that runs over several steps?**

It does. Multi-step processes are one of the three areas in which T. Rowe Price, a global investment management firm, uses Claude in its investment process, according to the September 10, 2026 announcement with Anthropic. In this area, the firm's teams work with Claude Cowork on knowledge-intensive tasks where consistency and oversight matter. It is listed separately from research, where investment professionals ask Cowork to synthesize complex information, and from tool building, where developers work with Claude Code.